To find the best AI model for a particular customer problem, one trust management company tests candidates extensively against golden datasets. That company is Vanta, and its Claude customer case study calls the practice an "eval driven framework". Vanta applied it when evaluating models for the feature that generates compliance remediation instructions, and it selected Claude.